**Briefing: Data, Identity, and Routing in Claude Desktop on AWS, Google Cloud, and Microsoft Foundry**

This briefing summarizes what Anthropic stated on June 22, 2026 about where things run and who controls them when an organization uses Claude Desktop through one of these three providers.

**Inference.** Inference is the step in which the model processes a request and produces a response. It runs on the organization's own cloud, in the regions that the organization configures.

**Conversation history.** History is stored locally.

**Connectors and telemetry.** Two further controls belong to the customer: the endpoints that data connectors reach, and the aggregated telemetry that Anthropic receives.

**Credentials.** End-user machines hold no cloud credentials, and administrators have no shared keys to rotate. Each employee signs in with an ordinary work account through Microsoft Entra ID, Workforce Identity Federation, IAM Identity Center, or any OIDC (OpenID Connect) provider, Okta being Anthropic's example.

**Routing.** A feature called the model guard keeps routing on Claude even when a setting has been misconfigured. Anthropic says that this holds in GovCloud as well.

**Microsoft 365 data.** For organizations with the strictest residency requirements, Anthropic points to its local connector for Microsoft 365. With the local connector, the connection stays between the device and Microsoft.